Server-side compaction is the primary context management strategy on Claude Platform for long-running conversations and agentic workflows. It addresses a problem that every growing conversation eventually meets: user messages and assistant responses pile up in the context window, which is the text a Claude model can reference while generating a response, until they approach the window's limit. A developer building a lengthy chat or a many-step agent on the Claude API should look to server-side compaction first.